Farah, a platform engineer, wants to hand her team one package for Claude. It should reach their hosted issue tracker and also a development database that each engineer runs on a laptop. She assumes that she must ship two separate packages, one for the cloud tool and one for the local tool.

A single Claude plugin can carry both. A plugin can bundle remote MCP servers, local MCP servers, or a mix of the two. An MCP server is the piece that connects Claude to a tool: a remote one is reached through the web, and a local one runs on the user's machine. Farah can reference a remote server for the tracker and a local server for the database.

Availability differs by type. A plugin referencing a remote MCP server makes it available everywhere, while a local one works in Cowork and Claude Code, not in chat.